**Q: If I add a new Python function under the same name as an existing tool, which version handles a call Claude has already made?**

The new one. In the Anthropic Python SDK tool runner with `betas=["inline-tools-2026-09-15"]`, passing a function tool to `runner.add_tools()` when a tool of that name already exists swaps the function immediately. A call that the model made in the message your loop is currently handling therefore runs the replacement function, not the old one.

As for timing in general, a function tool added this way becomes callable starting with the request that carries its definition to the model. A function tool here means a Python function defined with `@beta_tool`, or `@beta_async_tool` for the async client.